A Claude Code voice call, a beta feature on Pro, Max, Ultra and Team plans, starts from an open session. In Claude Desktop or at claude.ai/code, open a Claude Code session, click "Talk to Claude" in the prompt box, and begin speaking; click "End call" to hang up. On Claude Mobile, open a cloud session, tap the voice mode icon (the sound wave symbol), and tap the X when you are finished. If the icon is missing from a cloud session on mobile, update the app.